The Eedi plugin in the Claude marketplace supports three activities, according to its listing. Users can quickly find math questions that are aligned to their topics and standards, they can build sets of quizzes, and they can reveal student strengths and misconceptions. The questions involved are the ones the listing calls Diagnostic Questions, which it describes as going beyond right and wrong.